A freelance web developer works on an old laptop whose fan speeds up whenever Claude Code streams a long answer. She asks whether a newer version is lighter on the processor while text is arriving.

According to the Claude Code changelog, version 2.1.191 reduced CPU usage during streaming responses by about 37%. The method was coalescing text updates to 100ms, which means incoming text is grouped into updates at that interval.

The figure is the changelog's own approximation, written there as "~37%", and it applies to CPU usage during streaming responses. If she runs a version older than 2.1.191, updating brings the change. The same release also reduced long-session memory growth from the terminal output cache.